# Design note: choosing the name of a Claude Code plugin marketplace

The top-level `name` in `.claude-plugin/marketplace.json` identifies a Claude Code plugin marketplace, the catalog that people register and install plugins from. It forms the second half of every install id, `<entry-name>@<marketplace>`. Three constraints apply to it, and they surface at different moments.

**It must follow the naming rules.** This is the constraint that validation enforces. Running `claude plugin validate ./my-marketplace` reports a marketplace name that breaks the rules, and it does the same for plugin names.

**It can't be an official name.** The exact names of the official marketplaces, `claude-plugins-official` among them, are reserved. Validation gives no hint of this, because those names pass. The refusal comes when the marketplace is added to Claude Code, in a message beginning `The name '<name>' is reserved for official Anthropic marketplaces`. Adding the marketplace on your own machine exposes the problem before anyone else meets it.

**It should be unlikely to collide.** One user can't hold two marketplaces that share a name. A generic name risks clashing with another author's marketplace on a teammate's machine, so settle on a distinctive one before pushing the directory to a git host.

To retest from scratch after trying a placeholder name locally, clear out the test marketplace from the shell:

```bash
claude plugin marketplace remove my-marketplace
```

That command takes the marketplace away and uninstalls its plugins as well. You can then add the marketplace under its final name and install from it again.